**Q: My understanding is that Tines was only exploring bringing its capabilities into tools like Claude Code, not announcing a finished integration. Have I got that right?**

Yes. In Anthropic's case study on Tines, a workflow automation platform for security and IT teams, Product lead Stephen O'Brien described it as something under consideration: "Right now, one trend is MCP, and we're looking at how we might offer the connectivity power of Tines in more remote places, like Claude Code or third-party AI chat tools that teams have adopted." The case study says Tines was exploring ways to embed its capabilities directly into AI tools teams already use, which would help bring its workflow automation to wherever teams are having AI conversations.